**Q: I built an artifact in Claude that I'm proud of. How do I get it to show up on my Claude profile?**

Adding artifacts is available on Ultra plans, where Claude profiles (your page at claude.ai/u/your-username) are in beta. To add one:

1. Open the artifact.
2. Click "Share."
3. Choose "Anyone with the link."
4. Add it to your profile and follow any prompts.

The artifact won't appear instantly, because it goes through a safety and policy check first. Most checks finish in a few minutes, though some take longer. If the artifact isn't added, Anthropic may email you about it. Keep in mind that adding an artifact makes it public, even when your profile is private.